# Rules for client-side state when a Claude message thread compacts

An application that combines message threads with threshold compaction on the Claude API (beta headers `message-threads-2026-08-12` and `compact-2026-01-12`) usually tracks two things: the response `id` to continue from, and a local copy of the conversation for replay. A compaction changes both.

**Rule 1: never record the compaction response's `id` as the continuation point.** At the trigger, the API summarizes and stops, returning a `compaction` block, sometimes among server tool blocks, with `stop_reason` `"compaction"`. It keeps neither that response nor the messages of the request, and a continue request from that `id` gets a 404 error.

**Rule 2: inspect `content` before discarding anything.** A `null` value means there is no summary to build on. Detect the block itself instead of testing `stop_reason` alone, since a summary blocked by safeguards arrives with `"refusal"`.

**Rule 3: model compaction as a new thread.** Threads are append-only, so old turns can't be overwritten with the summary, and the unstored response can't be appended.

**Rule 4: account for async tools first.** Results that arrive later from a tool call still in progress can't be accepted by the new thread.

**Rule 5: move both pointers.** After the new create request succeeds, continue from that thread's first response `id`. The local copy now begins with the `assistant` message containing the `compaction` block, and recovery from a 404 error replays from there.

**Rule 6: order retained turns correctly.** Recent turns kept word for word go after that `assistant` message, and the last one is a `user` message. For models with preserved thinking, omit their `thinking` and `redacted_thinking` blocks.